`allowedPluginMarketplaces` entries were treated differently in third-party (3P) deployments from Claude Desktop v1.46388.1, released 2026-09-04. The change concerned entries set to `auto_install` or `required` that had no pinned commit SHA, or no `manifestSha256` in the case of a `url` source. Those entries began showing as available with a configuration warning. Before, they were removed from the marketplace list.